On the chart from her latest run, an immunology research associate sees the validation loss start to climb as training goes on. She wants to know what that means and what to change.

The scvi-tools troubleshooting guide, shipped with the Bio-Research plugin in Anthropic's anthropics/knowledge-work-plugins repository, calls this overfitting, identified by validation loss that increases. It gives the cause as a model that is too complex or one trained too long, and its three fixes address those causes. Against training too long, enable early stopping with `early_stopping_patience=10`. Against excess complexity, add regularization by setting `dropout_rate=0.2` when building the scVI model, or reduce the model to a single layer with `n_layers=1`.

```python
# 1. Enable early stopping
model.train(early_stopping=True, early_stopping_patience=10)

# 2. Add regularization
model = scvi.model.SCVI(adata, dropout_rate=0.2)

# 3. Reduce model complexity
model = scvi.model.SCVI(adata, n_layers=1)
```